**What's the name for the effect where Claude's text appears on screen as it's being written?**

*I've seen apps where the answer shows up bit by bit. I'm new to the Claude API and don't know what to search for.*

The feature is called streaming. With streaming enabled, the Claude API starts sending the response back before the model has finished producing the full output, so your users read the opening words while the rest is still being generated.

The gain is in perceived responsiveness: people watch the output arrive in real time, which can make an application feel significantly quicker. If you want a number to track for this, use time to first token (TTFT), the delay between sending the prompt and the model generating its first token.